**`taskSessionRetentionDays`**

`taskSessionRetentionDays` is the retention key, part of the automatic deletion of idle sessions, that covers every task in Claude Desktop on third-party platforms (3P), including new conversations that start as tasks. With Unified Claude, messages from the home screen start tasks, so admins who use `chatSessionRetentionDays` should set this key as well. On a Claude apps gateway, and before Claude Desktop 19.28495.0, use its earlier name, `coworkSessionRetentionDays`.